**Archive versus delete for Claude Managed Agents environments: two names for the same thing?**

They are separate operations with different conditions. Archiving makes the environment read-only, and the sessions that already exist continue. Deleting works only if no sessions reference the environment. An environment that still has sessions pointing at it can therefore be archived but cannot be deleted. In the Java SDK, both methods are under the beta namespace and take the environment's ID:

```java
// Read-only; existing sessions continue
client.beta().environments().archive(environment.id());

// Only if no sessions reference it
client.beta().environments().delete(environment.id());
```